**Why old Code sessions can vanish right after migrating under HIPAA**

Long-idle Code sessions can disappear from Claude Enterprise at Claude Desktop's first check after a migration, silently and even when starred, if the organization has the HIPAA configuration applied. Their idle time is measured from the last activity in Claude (third-party), meaning Claude Desktop on the cloud provider. Migrated chats and tasks face the same deletion, but their clock starts at the migration. The originals in the Claude (third-party) data on the computer stay as they were. The limit, which defaults to 30 days of inactivity, is `cleanupPeriodDays`.